**If my plugin version upload returns 200, that means the content scan came back clean, right?**

Not necessarily. A successful upload through the Claude API's Create Plugin Version endpoint (Plugins API, Claude Enterprise organizations only) can come back with a content scan warning. An HTTP 200 response can contain this:

```json
"content_scan": {
  "assessment": "warn",
  "reason": "credential_exposure",
  "status": "completed"
}
```

The request succeeded and the stored version was returned, yet the scan's assessment is `warn` and its reason is `credential_exposure`. Read `content_scan` in the response body rather than relying on the status code alone. The field is null when the version has not been scanned, so a 200 can also arrive with no scan result at all.